`Upload::from_path(path)` is an awaited, fallible constructor in the Anthropic Rust SDK. It takes the location of a file on disk and builds the upload that the Files API call `client.files().upload` expects. The media type is chained on after `.await?`, and the `Upload` type is brought into scope with `use anthropic::Upload;`.

```rust
use anthropic::Upload;

let upload = Upload::from_path("report.pdf").await?.content_type("application/pdf");
let file = client.files().upload(upload).await?;
```